**"Control plane" and "data plane" keep coming up around Managed Agents. Which one is my PHP app responsible for?**

Your app takes the data plane. In the recommended split for Claude Managed Agents, the control plane means creating and updating agents and environments, and it belongs to the Anthropic CLI, `ant`, which syncs version-controlled definition files through `ant apply`. The data plane means running sessions against an agent that already exists, and that is application code:

```php
$session = $client->beta->sessions->create(
    agent: $agentId,               // stored ID of the existing agent
    environmentID: $environmentId, // stored ID of the existing environment
);
```

When you must provision from PHP instead of the CLI, `$client->beta->agents->create` does the job, but run it during setup and never while handling a request.